Before a quarterly board meeting, a chief information security officer is drafting talking points in Claude. He needs current figures about his company and its suppliers, and he would like them in the same conversation as his draft. His organization keeps that information in Bitsight.

The Bitsight MCP server, offered as the Bitsight plugin in the Claude marketplace, can read Bitsight data and bring it into the conversation. It pulls five kinds of information: company ratings, findings, alerts, vendor portfolios, and threat intelligence.

This works because the server connects Claude to the organization's Bitsight data and the full Bitsight API. He asks in plain language, for instance for his company's rating and the findings on the vendors in a portfolio, and the data is pulled into the conversation where he is writing. No API call has to be written by hand.